Put an allow rule and a block rule for `api.example.com` in Bundles on the same Slack channel, and Claude Tag refuses the request; a matching Bundle credential at that level would not rescue it either. Move the block up to the workspace and the request succeeds, because Agent Proxy in an Anthropic-hosted environment stops at the channel, where only the allow matches. The rule behind both results is that a block entry, a domain entry with the action `{"type": "block"}`, beats everything at its own precedence level but cannot override a narrower one. The Claude Tag API is a Claude Enterprise beta.